To wipe the sign-in state of the `ant` CLI for the Claude API completely, with tokens revoked server-side and no profile, credential, or saved organization and workspace left, use `ant auth logout --all`. A lighter option suits the case where you only want to drop the credentials of the currently active profile (the stored sign-in used by default) while it goes on remembering its organization and workspace. That option is `ant auth logout` with no flag.